After a month of writing, a finance analyst called Kwame has a plugin skill for month-end reconciliation whose main file runs to 4,200 words. Much of it is long tables of edge cases. He wonders whether the file is too big and where the extra material should go.

By the create-cowork-plugin component schemas in Anthropic's anthropics/knowledge-work-plugins repository, it is too long. The rule is to keep the body of `SKILL.md`, the skill's main Markdown file, under 3,000 words, and ideally between 1,500 and 2,000. Detailed content moves into the skill's `references/` directory, which holds documents that are loaded on demand.

Kwame keeps the core procedure in `SKILL.md` and trims it toward 2,000 words. The edge-case tables go into a separate Markdown file under `references/`, where they remain part of the skill without counting against the body's length.